**How the tax-season-organizer Skill Delivers Its Results**

Anthropic's small-business plugin, kept in the GitHub repository anthropics/knowledge-work-plugins, includes a skill named tax-season-organizer. It prepares US federal tax material for an owner's accountant in two modes: a quarterly estimated tax figure, and a year-end 1099 package listing contractors who may need a 1099-NEC.

The format of the deliverable is the owner's choice. The skill instructs Claude to look up the `Output preference` field in the `## Business context` block, following the shared style guide rule in `../../shared/artifact-style.md`, and to deliver the estimate or the package in that form. The instruction is explicit that Claude should "never default to a markdown file."

The default is a visual artifact, meaning an HTML page rendered in the house style. It opens with the not-tax-advice line, and the deadline sits up top. A lead stat tile carries the headline figure, which is either the estimate or the 1099 count. The page also contains the assumptions table, and it shows missing W-9s as rows with a pill on each one.

An owner whose preference is "best for skill" also receives the visual artifact. The skill's stated reason is that this output is a status page over accountant-bound documents.

The status page does not change those documents. They keep the structure set in `reference/output-formats.md`, which defines the document layout for both the quarterly summary and the 1099 package. The numbers behind an estimate are documented separately in `reference/calculation-assumptions.md`, which holds the full tax math, the 2025 bracket table, a walkthrough of self-employment (SE) tax, YTD-vs-annualized treatment and missed quarters.